A finance systems developer keeps a table that links invoices to Jira Cloud tickets. After a reorganisation moved many tickets to another project, the labels stored in her table no longer match what Jira shows, and she needs to decide what to store from now on.

The jira-api skill in the claude-tag-plugins repository explains the cause. An issue has two identifiers: a key such as `PROJ-123`, and a numeric `id`. Keys can change if an issue is moved between projects, while the numeric `id` is stable. Most Jira Cloud REST API endpoints accept either one, so storing the `id` suits a long-lived link.

Paths written with `{keyOrId}` take both forms, for example:

```
GET /rest/api/3/issue/{keyOrId}/worklog
```

The skill says "most" endpoints, so she should check each call she uses.